**Rerunning Add compute before letting Claude Science change files**

The **Add compute** command connects a machine to Claude Science with remote control, and you copy it from **Remote compute** at claude.ai/science. For a Linux machine that you connected on or before December 17, 2026, the command has to be run on it again before you let code change your files. Answer yes to the questions during that run. Once file changes are allowed, code can change and delete files with no undo.